# Migration checklist: changing how Voyage AI vectors are stored

A team that runs retrieval for a Claude application plans to shrink its table of 1024-dimensional Voyage AI embeddings. These checks come before any schema change.

**Confirm model support.** Voyage AI's `output_dtype` parameter selects the returned data type, and lower-precision types are limited to supported models.

**Size the column for the chosen type.**

| `output_dtype` | Element type | List length at 1024 dimensions |
| --- | --- | --- |
| `float` | 32-bit (4-byte) single-precision float | 1024 |
| `int8` | 1-byte integer, -128 to 127 | 1024 |
| `uint8` | 1-byte integer, 0 to 255 | 1024 |
| `binary` | `int8` holding eight packed bits | 128 |
| `ubinary` | `uint8` holding eight packed bits | 128 |

A length check that expects 1024 entries will reject `binary` and `ubinary` output, whose lists are one eighth of the true dimension.

**Record the accuracy baseline.** `float`, the default, offers the highest precision and retrieval accuracy, so it serves as the comparison point.

**Test any bit-unpacking code.** In binary quantization, a positive value becomes 1 and anything at or below zero becomes 0. Bits are grouped in eights, most significant on the left. A known case makes a good unit test: the pattern 01001101 arrives as 77 in `ubinary` and as -51 in `binary`, where the offset binary method subtracts 128.

**Treat dimension cuts as a separate job.** Stored Matryoshka embeddings (coarse-to-fine vectors from models with multiple output dimensions, such as `voyage-code-4`) can be shortened. In Python, `np.array(embd)[:, :256]` keeps the leading 256 dimensions of the float vectors in `embd`. Each row of the sliced array `v` is then divided by its norm from `np.linalg.norm(v, axis=1, keepdims=True)`. Raise an error on any zero norm instead of dividing by it.